**What sets customer reach and profile count**

Two offerings from the same company can face different answers on who may receive Enterprise Frontier Safeguards (EFS) and on the number of user profiles required. One might be limited to eligible end customers (the company's own customers) with a profile for each, or two for those serving Claude onward. The other, on Claude Platform, might serve everyone and cover most with one shared profile. The difference comes from each offering's classification: the first is promptable, the second non-promptable.